**Questions teams ask before adopting Claude Managed Agents**

**Where is it available, and is it generally available?**
Claude Managed Agents is in beta, with the beta header `managed-agents-2026-04-01`. The beta covers four platforms: the Claude API, Amazon Bedrock, Claude Platform on AWS, and Claude Models on Google Cloud (Anthropic managed).

**Do the security settings work the same everywhere?**
They do not. Amazon Bedrock lacks some of them and uses other defaults for some, so check the differences before you follow the general recommendations there.

**Should we host the sandbox ourselves?**
The sandbox is where the agent's tools run, and the recommendation is the cloud option. Self-hosting is for teams whose tools have to run on infrastructure under their own control.

**Is zero data retention available?**
Managed Agents is not eligible for zero data retention (ZDR). The only exception is self-hosted Managed Agents under Legacy ZDR. A session is a stateful resource, and its transcript stays until you delete it.

**Can we restrict which IP addresses our requests come from?**
An organization admin can set up an IP allowlist for your organization. It is optional. It is worth considering when two conditions both hold: you use the first-party Claude API, and your organization's requests come from fixed public IP addresses that you control. Build the list carefully, because any address you leave off can be locked out.

**What should we watch once agents are running?**
Use webhooks to raise an alert when a session terminates, hits its budget, or goes idle, and find out the reason for each idle session. Keep the events you care about in your own logs and delete sessions once you are done with them.